To trace a spike, a backend developer named Ruslan pulls a full day of minute-by-minute token usage. One response cannot hold it all, so he has been working out fresh start times by hand and stitching the pieces together.

His team's integration uses the legacy Claude Enterprise endpoint `GET /v1/organizations/analytics/usage_report` with a `read:analytics` API key, and that endpoint has pagination built in. Ruslan takes the cursor from a response's `next_page` field and sends it as the `page` query parameter of the following request. The cursor is opaque, so he copies it as received and does not construct or interpret it. Here `NEXT_PAGE` stands for that value:

```
GET /v1/organizations/analytics/usage_report?starting_at=2026-03-05T00:00:00Z&ending_at=2026-03-06T00:00:00Z&bucket_width=1m&limit=256&page=NEXT_PAGE
```

A one-minute page holds at most 256 buckets, so a day takes several requests. New integrations should use `GET /v1/organizations/analytics/usage`.